The Gmail connector lets Claude download a file that is attached to one of the user's emails and then read it or work with it. PDFs and Office files are examples of attachments that Claude can handle this way. Opening attachments has limits: it isn't available in every organization, and it is also unavailable when an organization sets reading email to need approval or blocks reading email.